**How to select and copy conversation text with the keyboard in Claude Code**

These steps use the `Scroll` keybinding context, which covers conversation scrolling and text selection and is available only when fullscreen rendering is enabled. The keys shown are defaults.

1. **Bring the text into view.** Turn the mouse wheel, which triggers `scroll:lineUp` (`wheelup`) and `scroll:lineDown` (`wheeldown`), one line at a time. Ctrl+Home runs `scroll:top` and jumps to the start of the conversation.
2. **Show a cursor.** On v2.1.348 or later, press Shift+Left while the prompt is empty and nothing is selected. The `selection:extendLeft` action then shows a cursor in the conversation, and the arrow keys move it.
3. **Select.** Hold Shift with an arrow key. Shift+Left and Shift+Right extend the selection by one column (`selection:extendLeft`, `selection:extendRight`). Shift+Up and Shift+Down extend it by one row (`selection:extendUp`, `selection:extendDown`) and scroll the viewport when the selection reaches the top or bottom edge. Shift+Home (`selection:extendLineStart`) reaches the start of the line, and Shift+End (`selection:extendLineEnd`) reaches its end.
4. **Copy.** Ctrl+Shift+C or Cmd+C runs `selection:copy`, which places the selected text on the clipboard.
5. **Return to live output.** Ctrl+End runs `scroll:bottom`, which jumps to the latest message and turns auto-follow back on.

If the target is a link, move the cursor from step 2 onto it and press Ctrl+]. That key runs `selection:openLink`, which also needs v2.1.348 or later.

Dropping a selection from the keyboard has its own action, `selection:clear`, available from v2.1.234. It has no default key, so assign one in a `Scroll` block of `~/.claude/keybindings.json`, the file that `/keybindings` creates or opens.